To run a Claude Managed Agents agent on `claude-opus-5-6` from Go, the identifier string is wrapped in a small configuration struct when the agent is created. The string becomes the struct's `ID`, and the struct becomes the model setting among the agent's creation parameters:

```go
Model: anthropic.BetaManagedAgentsModelConfigParams{ID: "claude-opus-5-6"},
```

That wrapper type is `anthropic.BetaManagedAgentsModelConfigParams`. The line belongs in `anthropic.BetaAgentNewParams`, which the Go SDK passes to `client.Beta.Agents.New`, as the field called `Model`.